**Q: When launch-your-agent tailors one of its example agents to my company, how much does it actually rewrite?**

Very little, by rule. The examples bank of Anthropic's launch-your-agent skill gives Claude a personalization rule for adapting an archetype, which is an example agent shape for Claude Managed Agents, to a particular founder. Claude is to change only three things: the name/company/product slots, one sentence of domain context, and the output format.

The underlying config shape comes from the cookbook or doc that the archetype traces to. A founder who picks the Data analyst archetype, for example, would see their company name, a sentence about their domain and their preferred output format, while the configuration follows the `data_analyst_agent` cookbook.